Two mistakes can creep in when raw-response code is updated for the `anthropic` Python SDK 1.x: awaiting something twice, and rewriting a `.text` or `.parse()` that belongs to some other object. Tracing the origin of each value keeps the edits on target. It may have passed through a variable, a function's return value or a fixture, and it qualifies only if the trail ends at a `.with_raw_response.` call. Values from `.with_streaming_response` need no changes from their 0.x form.